The support desk at a furniture retailer is moving its Claude API integration from raw HTTP calls to the official C# SDK. The old code read `stop_reason` and `output_tokens` out of the JSON reply. When the developer runs `strings` on `Anthropic.dll` and searches for those names, nothing comes back, and she wonders whether the SDK dropped the fields.

Both fields are there. Snake_case wire names are stored in the DLL differently, so `strings` does not surface them. A C# property is the PascalCase equivalent of its wire field, which makes the translation mechanical:

```csharp
Console.WriteLine(response.StopReason);          // stop_reason
Console.WriteLine(response.Usage.OutputTokens);  // output_tokens
```

For any other field name known from the Claude API docs, she capitalizes each word, drops the underscores, writes the property and compiles, with no further probing for the snake_case string.